Halfway through defining the numbers his clinic-supply company tracks, Owen was moved to another project. He has to see which definitions are finished, review the query behind one of them, and pass the rest to a colleague.

Atlan's Analytics Agent plugin in the Claude marketplace has a skill for this, called analytics-build. It sets up, resumes or hands off metrics on the user's data, so it covers starting the work, picking it up again, and transferring it. The skill is used for metrics in the `.atlan-analytics/` folder. Within that scope it covers a metric's details, its SQL or its checks, what is ready, saving, and creating a new workspace. Owen can ask what is ready, look at the SQL for the metric he is unsure about, save the work, and hand it off.